Olu is writing an architecture note for a university research computing team that uses Claude on Google Cloud's Agent Platform. A reviewer has left a comment: the team has set its own bucket on the project, but which requests does that setting apply to?

The setting is the customer-owned storage control in the Claude API's beta Google-managed project Data Controls API. It is the customer's Cloud Storage bucket that is set for each region. Its type, `BetaGoogleManagedProjectStorageControl`, is either `BetaGoogleManagedProjectStorageDisabled` or `BetaGoogleManagedProjectStorageEnabled`.

Olu can answer the reviewer in two lines. The control covers the project's requests that name no user profile. It also covers requests that name a user profile, when that profile has no bucket of its own for the project. He adds that the bucket is set region by region.